`archive`, called on `client.beta.environments` in the Ruby SDK, turns a Claude Managed Agents environment read-only and lets the sessions that already exist on it continue. Its neighbor `delete` carries a precondition: it works only if no sessions reference the environment. Both beta methods receive the environment ID as their single argument.

```ruby
# Read-only; existing sessions continue
client.beta.environments.archive(environment.id)

# Only if no sessions reference it
client.beta.environments.delete(environment.id)
```